Pointing a Claude Code plugin at a directory works for skills but not for agents. In `.claude-plugin/plugin.json`, every agent entry has to be a `.md` file, while every skill entry has to be a directory (`"."` is the plugin root). Output styles, workflows, and themes allow a file or a directory. The five keys behind these components accept only paths, one or an array of them: `agents`, `skills`, `outputStyles`, `workflows`, and `experimental.themes`.

```json
{
  "agents": ["./custom-agents/reviewer.md", "./custom-agents/tester.md"],
  "skills": ["./extra-skills/", "."],
  "outputStyles": "./styles/"
}
```